PHP applications that reach Claude through a cloud provider can stay on Anthropic's official PHP SDK, which has a dedicated client for each of three platforms. An application on Amazon Bedrock uses `Anthropic\Bedrock\MantleClient`. One on Google Vertex AI uses `Anthropic\Vertex\Client`, and one on Microsoft Foundry uses `Anthropic\Foundry\Client`. The Bedrock client, for example, is created like this:

```php
use Anthropic\Bedrock\MantleClient;

$client = new MantleClient(awsRegion: 'us-east-1');
```